**Q: I understood that streaming-input sessions in the Claude Agent SDK survive hitting `maxTurns`. So why did my TypeScript `for await` loop throw at the end?**

Both things are true. With streaming input, where you feed a stream of messages into one session, the session stays alive past a cap result. In TypeScript, though, the loop throws when the last response ends in an error result, such as `error_max_turns`. Wrap the loop in a try block to continue past it:

```typescript
// turnPrompts() is your async generator of SDKUserMessage objects
const session = query({ prompt: turnPrompts(), options: { maxTurns: 8 } });

try {
  for await (const message of session) {
    if (message.type === "result") console.log(message.subtype);
  }
} catch (error) {
  console.error(error);
}
```